**Reading the workspace ID from a Messages API response in Python**

*New to the Anthropic Python SDK. I want to print the workspace ID for a call. Where do I get at the HTTP headers?*

Go through `with_raw_response`, the accessor that gives you a response with its headers, and read `anthropic-workspace-id`. Before running this, put a key scoped to a single workspace in `ANTHROPIC_API_KEY`. An Admin API key is the wrong credential here.

```python
import anthropic

client = anthropic.Anthropic()

response = client.messages.with_raw_response.create(
    model="claude-opus-5-6",
    max_tokens=1024,
    messages=[{"role": "user", "content": "Hello, Claude"}],
)
workspace_id = response.headers.get("anthropic-workspace-id")
print(f"Workspace ID: {workspace_id}")
```

The printed value starts with `wrkspc_`, for example `wrkspc_01JwQvzr7rXLA5AGx3HKfFUJ`. It identifies the workspace that your key resolved to.